**Reversible and irreversible operations on a Claude encryption key**

Most operations on a customer-managed encryption key (CMEK) for Claude go in one direction only. A CMEK key is held in the customer's key management service (KMS), and Claude stores a record pointing to it. At any moment the key is Not attached, In use, Unavailable or Deleted.

*The one round trip.* A key that is In use lets Claude read and write the data. Disabling it, or removing Anthropic's access, makes it Unavailable within 1 hour, and requests fail. Re-enabling it or restoring access returns it to In use.

*The way in.* Attaching takes a key from Not attached to In use, with no path back, because an attached key can be neither removed nor replaced. A key is attached to a workspace, or on Claude Enterprise added to the organization, and it protects data written after it takes effect. On Claude Platform the workspace's data retention setting becomes locked as well.

*The way out.* Deletion can start from In use or from Unavailable. Deleting the key in the KMS, scheduling its deletion and destroying its key material share one consequence: Anthropic can't recover the protected data, since it holds no copy of the key.

*The record.* **Delete encryption key** in the Claude Console removes Claude's record, which is also permanent. It is allowed only when no workspace uses the key, and archived workspaces count.

*Nothing to reverse.* Rotation of key material inside the same key happens in the KMS whenever the customer chooses, and Claude requires no matching step. Earlier key versions should stay enabled afterward.